**Briefing: games, tutors, and file uploads in Claude-powered artifacts**

*What is a Claude-powered artifact?*
An artifact is something Claude creates for a user in the Claude app. Anthropic's article "Build and share AI-powered apps with Claude," dated July 25, 2025, announced that Claude can now create artifacts that themselves interact with Claude through an API. That connection is what turns an artifact into an AI-powered app, and Anthropic's phrase for the result is apps "where the economics actually work for sharing."

*Had anyone built games this way?*
Yes. Under the heading of community ideas, Anthropic reported that early users had already made AI-powered games. The NPCs (non-player characters) in these games remember conversations and adapt to the choices that a player makes.

*Were there educational uses?*
The same list included learning tools. According to Anthropic, these adjust to the skill level of the individual learner and provide personalized tutoring.

*Can files be brought into an artifact?*
An update note on the article, dated July 17, 2025, says that they can. Its wording is: "Upload PDFs, images, and more into your artifact."

*Whose account of these uses is this?*
The games and the learning tools are Anthropic's own report of what early users had built with interactive artifacts as of the July 25, 2025 article.